**Q: If a stock clears one of the screens in the idea-generation skill, can I treat it as vetted?**

No. The idea-generation skill in anthropics/financial-services warns that "Screens surface candidates, not conclusions", and it says that every screen output needs fundamental work. Passing the value, growth, quality, short or special situation screen only earns a stock a closer look. The skill adds that the best ideas often come from intersections, where a company fits more than one profile at once. Its example is a quality company available at a value price because of a temporary headwind, meaning a short-lived difficulty for the business.